HTTP status 404 can appear at two points when a platform uses status change webhooks for Enterprise Frontier Safeguards (EFS) on Claude Platform. If it comes back while the platform retrieves the user profile named by `data.user_profile_id` in a `user_profile.program_status_updated` event, the customer's user profile was deleted. If it comes back, or a 403 does, while the platform registers its organization webhook endpoint, the webhook registration fixes are the procedure to follow.